**Turning away new work for an agent until you say otherwise**

You notice that a self-hosted agent has several sessions underway with the wrong instructions, and you want them interrupted and no more work accepted. Self-hosted Claude Managed Agents gained a way to get both results from one request on December 9, 2026. New work stays refused up to the moment you lift the state by unpausing. Allow for the exception that some work may go on anyway. The operation is called pausing an agent.